"The menu item isn't there," reports a developer at a cycling apparel brand who wants Claude to query the returns system over an MCP tunnel. In claude.ai, **Organization settings** shows no **Tunnels** page. A link to the page that opens some other settings page is the same problem.

Three conditions need checking:

1. The person is an Owner (Owner or Primary Owner).
2. The organization is on the Enterprise plan.
3. No compliance configuration rules out tunnels.

When all of them hold and the page is still absent, the next step is to ask the Anthropic account team for access to MCP tunnels.

A different sight has a different meaning. If the **Tunnels** page opens but allows only archiving and revoking, the organization has lost the use of tunnels, and that restricted view is expected.